A computer science student wants her first Claude project to be a helper that nudges her about assignment deadlines. She assumes that a single function for saving the nudge will do, and she isn't sure what else the helper would need.

Claude tool use, in which Claude asks the developer's code to run functions, fits the project, and the Claude Academy course on Claude with Google Cloud's Vertex AI builds a reminder system in Python with three tools. `get_current_datetime` is there because Claude needs to know the current date and time. `add_duration_to_datetime` is there because, as the course puts it, Claude isn't perfect with date time addition. `set_reminder` is there because the system needs a way to set a reminder, although the course's version only prints a confirmation. The student would pass all three schemas to Claude in the `tools` list.